Slack identifies a channel as something like `C05HJKL6MNP`, while a request that changes Claude's settings there is addressed to an `slch_` ID. A filtered list in Python converts one to the other:

```python
client = anthropic.Anthropic()

page = client.beta.organization.claude_tag.slack_channels.list(
    slack_workspace_id="T01ABCD2EFG",
    slack_channel_id="C05HJKL6MNP",
)
```

Each entry in `page.data` has a `channel.id`; keep that value for later updates. The method, `slack_channels.list`, is part of the Claude Tag API, a beta restricted to Claude Enterprise organizations.